How can one embedding model serve several vector lengths? Voyage AI models with multiple output dimensions, `voyage-code-4` among them, arrange a text's representation from coarse to fine within the same vector, a result of the technique called Matryoshka learning. For text that is about to be embedded, no manual trimming is needed, because the Voyage AI API can return the shorter vector itself. The parameter that requests this is `output_dimension`; passing `output_dimension=256`, for example, yields vectors with 256 dimensions.